**What teleport does when it runs**

Teleport is the Claude Code feature that brings a cloud session into your terminal. When you teleport, Claude verifies that you're in the correct repository and loads the conversation locally. To get the session's branch as well, check the teleport requirements (clean git state, the correct repository, the branch pushed to the remote, and the same claude.ai account) and then run:

```bash
claude --teleport
```